**Is there anything in Anthropic's knowledge-work-plugins repo for building a native Mac video app on Zoom?**

Yes. The partner-built Zoom plugin in Anthropic's knowledge-work-plugins GitHub repository includes a skill named `zoom-video-sdk-macos`, stored at `partner-built/zoom-plugin/skills/video-sdk/macos/SKILL.md`. It covers the Zoom Video SDK for macOS native desktop apps. Its description says to use it "when building custom macOS video sessions with native UI control, tokenized join, and desktop-oriented media/device workflows." The skill belongs to a larger Claude plugin for planning, building, and debugging Zoom integrations, and it is the piece of that plugin aimed at custom video session apps on the Mac desktop.